Gulsen Mutua maintains a TypeScript service that talks to a database over HTTP, and she needs code that both unpacks the binary rows the server sends and packs new rows to send back. The format is ClickHouse RowBinary, and the server is the ClickHouse HTTP server. The clickhouse-js-node-rowbinary skill in the ClickHouse Best Practices plugin for Claude is described for this job: it generates TypeScript or JavaScript code that reads and decodes RowBinary streams and also writes and encodes them. The description puts "AND" in capitals between the two directions, so the skill is not limited to reading. It says to use the skill whenever a user wants to parse or produce RowBinary, which covers both halves of Gulsen's task.